A retailer runs a catalog clean-up agent overnight. It kept stopping to ask for permission while everyone slept, so a developer made the C# client say yes to everything.

That shortcut should be removed. In Claude Managed Agents (beta), you write the approval function for paused tool calls, meaning those with evaluated permission "ask". It takes the tool's name and its input, an `IReadOnlyDictionary<string, JsonElement>` in C#, and either asks a person or applies your own rule. When nobody is watching the run, it should deny, and it should never allow every paused call.

```csharp
bool Approve(string name, IReadOnlyDictionary<string, JsonElement> input)
{
    if (!operatorPresent) return false;
    Console.WriteLine($"Allow {name}? (y/n)");
    return Console.ReadLine() == "y";
}
```

`operatorPresent` is the application's own flag, false for the overnight job. A real prompt would also show the input. The returned value becomes `Result = "allow"` or `"deny"` in the `BetaManagedAgentsUserToolConfirmationEventParams` sent to the session.